**Q: I've shipped Zoom RTMS for meetings using OAuth. Now I'm moving to Video SDK sessions, and my understanding is that OAuth scopes don't apply there. Am I right?**

That's right. The RTMS webhooks reference in the partner-built Zoom plugin (anthropics/knowledge-work-plugins) describes two different setups. Meetings and webinars use a General App in Zoom Marketplace, authenticated with OAuth credentials and granted scopes such as `meeting:read:meeting_audio`. Video SDK uses a separate app type, the Video SDK App, and relies on SDK Key/Secret credentials instead of OAuth scopes.

In practice, RTMS for Video SDK sessions requires a Video SDK App, not a General App, and authenticates with the SDK Key and Secret, not the OAuth Client ID and Secret.